# Deployment review: one token file mounted twice

**Change under review.** A deployment manifest for a Linked billing back end (Claude Platform OAuth, beta, on the Claude API) points `ANTHROPIC_IDENTITY_TOKEN_FILE` and `CLIENT_ASSERTION_FILE` at the same path. The team's federation rule leaves its audience blank. The runbook in the same change says "never resend an authorization code."

**Finding 1: split the tokens.** The back end presents an identity-provider JWT in two places, and each checks the audience differently. Federation, which grants Claude API access, wants the federation rule's audience; with the field blank, that is `https://api.anthropic.com`. `auth.claude.com` wants a client assertion with exactly one audience, the **Expected audience** on the app's **Client authentication** tab. With a blank rule the two values usually differ. Adding both audiences to one JWT doesn't help, since the assertion allows only one.

Requested fix: obtain two JWTs from the identity provider, one per audience. Write the federation JWT to the file that `ANTHROPIC_IDENTITY_TOKEN_FILE` names, where the SDK and CLI look for it. Write the client assertion to the file that `CLIENT_ASSERTION_FILE` names.

**Finding 2: correct the runbook.** The code exchange swaps a customer's single-use code for a connection ID and OAuth tokens. The code does work only once, yet resending it after a timeout is safe. When the first request never arrived, a retry inside the code's 5 minutes succeeds. When it did arrive, the retry gets `invalid_grant` and alters nothing.

Requested fix: replace the line with "After a timeout, send the same code once more. On `invalid_grant`, check whether the customer is linked. If they aren't, restart from the pushed authorization request."